**Reviewing a colleague's PHP: their loop over a Claude session's resources has a `continue` for `memory_store`. Can I drop that line?**

Keep it. On a Claude Managed Agents session, a resource whose type is `memory_store` has no `id`. A loop that reads `$entry->id` should therefore check the type first and skip that entry. With the beta resource listing in the Claude PHP SDK, the pattern is:

```php
$listed = $client->beta->sessions->resources->list($session->id);
foreach ($listed->data as $entry) {
    if ($entry->type === 'memory_store') continue; // has no id
    echo "{$entry->id} {$entry->type}\n";
}
```

The order of the two lines matters, since the `$entry->type === 'memory_store'` test has to run before anything reads `$entry->id`.